Priya is about to hand Claude Code to forty engineers whose requests go through the company's Google Cloud project. In her pilot she typed `opus` as the model and assumed it would always mean the newest release.

On Google Cloud's Agent Platform (formerly Vertex AI) that assumption is wrong. An alias such as `sonnet` or `opus` is a short name, and when nothing is pinned it resolves to Claude Code's built-in default for Agent Platform. That default can trail the newest release, and it may not yet be enabled in her project. For a deployment to multiple users, Priya should pin specific model versions, which means fixing each alias to an exact Agent Platform model ID:

```bash
export ANTHROPIC_DEFAULT_OPUS_MODEL='claude-opus-4-8'
export ANTHROPIC_DEFAULT_SONNET_MODEL='claude-sonnet-5'
```

She should set these pins before the rollout begins.